Fifty attempts sounded like a safe number to a developer at a rooftop-solar installer. Her agent writes a customer proposal that has to meet a long checklist, and she wants it to have plenty of chances to get every item right.

In Claude Managed Agents, such a job starts with the `user.define_outcome` event: the harness grades each iteration against a rubric, and the agent revises. The number of rounds is set by `max_iterations`. The field is optional, and leaving it out gives the default of 3. It can be raised, but the maximum is 20, so 50 is out of range. She settles on 5 in her TypeScript SDK event:

```typescript
{
  type: "user.define_outcome",
  description: "Write the solar proposal as proposal.md",
  rubric: { type: "text", content: "- States panel count and total price" },
  max_iterations: 5, // optional; default 3, max 20
}
```